The tool that starts a subagent, in a coding agent where Claude Fable 5.1 delegates work, should hand control back right away. It does not hold its response until the subagent completes. Returning immediately leaves the lead agent, the model doing the delegating, free to take up other work while the subagent runs. The subagent's result reaches the lead afterward in a later `user` message, and waiting is handled by a separate tool.